**No static cloud credentials for Claude workflows on GitHub**

Does running Claude through Amazon Bedrock, Google Cloud's Agent Platform, or Microsoft Foundry from a GitHub workflow mean saving fixed cloud credentials in the repository? It does not, and a Claude API key isn't used for authentication either. Whichever of the three providers you choose, the Claude Code GitHub Action, which runs Claude Code in your workflows, has you authenticate through OIDC identity federation.